**Q: I'm reading through the anthropics/k12-teacher-skills repo on GitHub. What is `learning-commons-kg.md` for, and does the lesson planning skill always use it?**

It is a reference file for the `k12-lesson-plan-creation` skill, and it lists the sequence of calls to make to the Learning Commons Knowledge Graph, one sequence per subject. The skill uses it in Step 2, and only when the Knowledge Graph tools are available. If those tools are missing, the file is skipped entirely and the fallback described in Step 2 of SKILL.md applies. When the Knowledge Graph is connected, the calls are required: the file says calling it is mandatory and that "not calling it is a critical failure."